Removing a Claude Managed Agents session that is no longer needed takes one line of Ruby. The input is the session ID, available as `id` on the object that `client.beta.sessions.create` returned earlier. That value is passed directly, with no keyword in front of it. In the Ruby SDK, the method to call for this cleanup is `client.beta.sessions.delete`.

```ruby
session = client.beta.sessions.create(
  agent: agent.id,
  environment_id: environment.id,
  async_tools: {type: "enabled"}
)
client.beta.sessions.delete(session.id)
```